**I added `https://api.githubcopilot.com/mcp/x/issues` to Claude as a custom connector with just my GitHub App's client ID, and sign-in fails. What did I miss?**

The client secret. GitHub doesn't issue a token without it, so a connector with only a client ID fails when people sign in. For a toolset or read-only URL of GitHub's remote Model Context Protocol (MCP) server:

1. Register a GitHub App with the callback URL `https://claude.ai/api/mcp/auth_callback`.
2. Generate a client secret and copy it with the client ID.
3. Install the App on each organization or account whose repositories people need. An organization install needs approval from one of that organization's admins.
4. In **Add custom connector**, under **OAuth client**, choose your own OAuth client and enter both values.